Final usage and the assembled content blocks of a streamed Claude API response are both found on one object: the message available when the stream is over. Ruby code gets that message from the Anthropic Ruby SDK helper `accumulated_message`, which waits for the stream to end before returning. A developer who also wants live text should iterate `stream.text` beforehand; afterwards it produces nothing.

```ruby
stream = client.messages.stream(
  model: :"claude-opus-5-6",
  max_tokens: 64000,
  messages: [{ role: "user", content: "Summarize the rules of chess" }]
)
message = stream.accumulated_message
puts message.usage.output_tokens
```